An in-depth look at one ad platform, at the level of campaign, ad group, ad, keyword, search term, audience or product, comes from the skill `adspirer-analytics-platform-reports` in Adspirer Marketing Analytics, a Claude marketplace plugin. A blended report across platforms is a separate job. Spend, clicks, conversions, cost per acquisition (CPA), return on ad spend (ROAS) and trends by channel are assembled by the plugin's other reporting skill, `adspirer-analytics-cross-channel`.